Looking up the topic, start time or join link of an existing Zoom meeting takes one request and the meeting's ID. The Zoom plugin's rest-api skill wraps that request in a Node.js function called `getMeeting`, which returns the parsed JSON so that the caller can read its fields:

```javascript
const meeting = await getMeeting(accessToken, 93123456789);
console.log('Meeting:', meeting.topic);
console.log('Start time:', meeting.start_time);
console.log('Join URL:', meeting.join_url);
```

Underneath, the function calls `GET https://api.zoom.us/v2/meetings/{meetingId}`.